Claude Desktop refuses to load a managed MCP server entry that has no-click Windows sign-in turned on but incomplete OAuth fields. Such an entry must carry a **Client ID** and a **Scope**, and must name the authorization server through **Tenant ID**, one **Authorization server** entry, or the **Authorization URL** and **Token URL** pair. Put `openid` in the scope, except when the OS identity broker is the sign-in flow, and add `profile` or `email` where the identity provider releases the user name or email address only with it. These are the requirements of **Auto-connect** (`oauth.autoConnect`, version 20.10192.0 or later).